A community legal skill that declares an MCP connector will be turned away by the Legal Builder Hub if the allowlist is in restrictive mode and no connectors have been approved. Approval means giving the URLs of the permitted MCP servers during setup, since nothing is filled in by default. For that reason the `cold-start-interview` skill of the `legal-builder-hub` plugin prompts restrictive-mode users to paste those URLs. They are stored in the `connectors:` field of `allowlist.yaml`.